To manage Zoom team chat messages for all users, an app needs APIs for sending, updating, deleting, reacting to and getting messages, getting a forwarded message, marking messages read or unread, sending and uploading chat files, and listing a user's messages. The classic OAuth scope associated with that set is `chat_message:write:admin`. An app that also handles reminders, bookmarks or scheduled messages will not find those APIs in its list; they appear under the current-user scope `chat_message:write`. See `classic-scopes.md` in the Zoom plugin for Claude, anthropics/knowledge-work-plugins.